Letting employees solve their own workflows with a general-purpose agentic tool was the goal that Cyera VP of AI Steve Klementowski described in Anthropic's case study. The options Cyera looked at first fell short because they all needed an engineer at the keyboard. The team had thought about maintaining its own wrapper app around Claude Code and had reviewed open-source agentic AI projects, whose interfaces suited someone who already knew what a cron job was. For an approachable interface to that capability, Cyera picked Claude Cowork.